**Diagrams and citations from a Word file**

A design specification written in Word might carry diagrams and screenshots that matter as much as its paragraphs, and the developer may want citations as well. The general advice for .docx files on the Claude API, converting to plain text and including it in the message, isn't the route for this case. For a .docx file containing images, convert it to PDF format first. The feature that then handles it is PDF support, which has image parsing built in and allows citations from the resulting PDF.